# Worked Example: Sizing a Release-Notes Feature on Claude

A team wants Claude to draft release notes from merged pull requests. Claude Platform gives them three options: a single Messages API request, a workflow of several requests in an order their code sets, or an agent that picks its own steps.

**Before building anything,** the team writes down what a good release note looks like. That description gives them something to test the simplest option against. A support team would do the same, perhaps defining a good reply as one that answers the customer's question, follows the refund policy, and needs only light edits.

**The first build is a single request,** because the rule is to start with the simplest option and move up only when a test shows it falling short. The team runs it on last month's releases and grades each note.

**The signal to move up** comes when a prompt fix for one kind of release makes the notes for another kind worse, and further fixes keep trading off in the same way. The team then tries a workflow, which handles the routine releases.

**Some releases remain** whose steps can't be listed ahead of time. An agent is proposed that would publish straight to customers, with no review and no way to pull a note back. The team asks three questions. Is a better result worth the higher cost and longer wait? Does Claude do this kind of task well? Can a wrong step be caught and recovered from with tests, a review, or a rollback?

The third answer is no, and one no is enough to rule out the agent. The workflow stays for routine releases, and the others go to a person.